**A nightly job is stuck waiting for a click**

Each morning, Ingrid finds her overnight dependency check paused, asking for approval. It began after her team's Claude Desktop moved to a new third-party (3P) configuration and her scheduled tasks were carried over.

The automatic copy of earlier third-party sessions brought those tasks from the previous configuration on her computer, and it treats permission modes in two ways. A scheduled task that ran on **Auto**, or in bypass permissions mode, arrives on **Auto**, provided the app offers that mode. Any other task arrives without a permission mode.

A task without its mode stops and waits for Ingrid each time a run needs an approval. The fix is to set the task's permission mode again. This describes a copy made by Claude Desktop 5.11492.0 or later; after a copy by an earlier version, every task waits for approvals until its mode is set.